By default, merges come before folds, so combining the `orders` and `shipping` subagents would have been the opening change for the sample support desk. The returns fold took that place and became variant `v1` instead, because the person running the audit requested it. A fold here means moving a subagent's work into the main agent. The departure from the default order is noted at the top of the worklist in the plan for the 2026-10-08 support-desk example run of single-agent-loop-kit, a GitHub repository from Anthropic.